An empty or non-string `command` in an Agent SDK MCP server configuration triggers `"command" must be a non-empty string`, and a malformed `args` triggers `"args" must be an array of strings`. Remote servers can fail with `A remote server needs a "url" string` or `A "url" needs "type": "http" or "sse"`, while a `type` that isn't supported gives `Unsupported "type"`. All five messages come from the check on `McpServerConfig` values performed by `setMcpServers()`.